**Billing errors and billing options added to the Anthropic Java SDK on 2026-11-17**

Billing was the main subject of the Anthropic Java SDK release of 2026-11-17, version 3.10.0. Linked billing refusals received error codes, messages gained a code for a reached contract spend limit, `contract_spend_limit_reached`, and `user_profile_billing_not_authorized` was added too. The release also supported one new request parameter, in beta, named `billing_policy`.